**How to run a long Claude Code session through compaction**

A long Claude Code session eventually compacts: the conversation history is summarized so that it fits the context window. These steps limit how fast the window fills and account for what changes when the summary is made.

1. **Send heavy research to a subagent.** A subagent works in a context window of its own, so the large files it reads never enter the main conversation. What returns is a summary plus a small metadata trailer. In Anthropic's illustrative session the subagent consumed 9,890 tokens, and its summary cost the main context 420.

2. **Leave background work running.** Background commands and background subagents continue through compaction, so there is no need to restart them. Claude Code also reminds Claude which ones are still active, to prevent a second copy from being started.

3. **Rely on the refreshed git status, if the session had one.** For a session that began with a git status snapshot, Claude Code takes a new snapshot from the repository after compacting.

4. **Supply hook output again with a SessionStart hook.** Whatever hooks added to context earlier is folded into the summary with the rest of the conversation. For text that has to appear in the compacted context, set up a SessionStart hook that matches the `compact` source. Claude Code runs such hooks and adds their output there.